**`!` shell commands in skills and custom commands**

A `!` shell command in a Claude Code skill or custom command faced a new check from version 2.1.290, released October 5, 2026. If the command contained raw control characters, it was refused, and a message showed where those characters were. Two characters were exempt from the check: tab and newline.